**Incomplete tool calls in Resumable Messages**

An incomplete tool call is a call to a client tool (a tool that your application runs) that was still unfinished when Claude's turn paused. It can occur on Claude API requests that enable Resumable Messages, the beta feature behind the `resumption-2026-10-08` header, because a turn can pause inside a call. Two things are ruled out for an incomplete call: parsing it and running it. Your code leaves it alone and continues the turn with the resumption token.